Beta headers on the Claude API give a request access to experimental features and new model capabilities before those become part of the standard API. One example is `compact-2026-09-04`, the header required for on-demand compaction. That beta feature lets an application send a conversation with the `compaction` parameter through the Messages API and receive a summary from Claude in place of a reply.